Custom retry logic on the Claude Messages API is the one case where a developer must pass a refusal's credit along by hand; server-side fallback and client-side fallback apply it automatically. The manual steps are to send the `fallback-credit-2026-07-01` beta header and to copy `fallback_credit_token` from the refusal onto the retry to another model. Applications built on Managed Agents can't use this mechanism. It is called fallback credit, and it is in beta on select models only.